`something already exists at the memory store's path` and `cannot create the memory store's folder` are both host-side mount errors that a Claude Managed Agents (beta) self-hosted worker can log, and each has its own fix. The first means that a killed worker left a directory behind. Delete the directory named in the log, knowing that its unsynced edits are lost. The second means that the worker user can't create directories under `/mnt/memory`. Make that path writable for the worker user:

```
mkdir -p /mnt/memory && chown <worker-user> /mnt/memory
```